Thirty minutes is the zero-day vulnerability response time that a claude.com case study reports for one Claude customer, compared with the days of manual investigation and coordination needed before. A related figure in that study concerns average investigation time, which fell from days to minutes. Both results belong to the platform built by Cogent, an applied AI lab that uses Claude to automate security work across the vulnerability lifecycle.